**Briefing: How Organization Data Settings Change Compliance API Session Transcripts**

To engineers joining the work on session retrieval: three data settings alter what the Compliance API returns for sessions, and each does so in its own way. A local session is one that runs on a user's machine or in a Claude add-in; a remote session runs in the cloud.

**HIPAA readiness narrows products and time.** An organization with this enabled gets local session data from Cowork and Claude Code and from no other product. The data is stored for 30 days, so a job that copies it must run inside that window.

**Zero data retention removes the session.** If it is in effect for a session, that session is excluded.

**Customer-managed encryption keys affect availability.** Local session transcripts are delivered as usual. While the key cannot be used, a call to the messages endpoint yields 503 Service Unavailable instead of the transcript, although session metadata still appears in listings.

| Setting | Result |
| --- | --- |
| HIPAA readiness | Local data for Cowork and Claude Code only, kept 30 days |
| Zero data retention in effect | Session excluded |
| Customer-managed key, usable | Local transcripts as usual |
| Customer-managed key, unusable | 503 for messages; metadata listed |

One limit is independent of these settings. Neither local nor remote transcripts ever contain thinking blocks or tool definitions, so their absence from an export is expected and does not indicate a configuration problem.